**`claude_directory_case_created`**

`claude_directory_case_created` is an activity type in the Compliance API feed, `GET /v1/compliance/activities`. It records that a member of the organization opened a case in the Claude directory, such as a request for Verified status or an appeal of a directory decision. `case_id` identifies the case, and `case_type` says what the case asks for: `appeal`, `oauth_app_review`, `unspecified`, `upload_hosts_request` or `verified_request`. An excerpt looks like this:

```json
{
  "type": "claude_directory_case_created",
  "case_id": "dcas_01HX...",
  "case_type": "verified_request"
}
```